**`_meta` on MCP requests, including `completion/complete`**

`_meta` holds request metadata in the Model Context Protocol (MCP). In the 2026-07-28 specification, every request MUST include the required `_meta` fields, and `completion/complete`, the request for argument suggestions, is no exception. The metadata covers three keys:

- `io.modelcontextprotocol/protocolVersion`
- `io.modelcontextprotocol/clientInfo`
- `io.modelcontextprotocol/clientCapabilities`

Short examples of completion requests may leave `_meta` out for brevity, but the requirement still applies to requests that a client actually sends.